**Q: The triage skill in Anthropic's security scanning repo just ranks findings, doesn't it? I assume verification is out of its scope.**

It covers both. The triage skill, part of the repo accompanying Anthropic's guide "Using LLMs to secure source code," does verification (confirming a finding is exploitable) as well as triage (assessing patching priority). Anthropic lists three things it performs: multi-vote verification per finding, deduplication across runs, and re-ranking by derived exploitability. What comes out, in the guide's words, is "a short, ranked, owned list instead of a raw dump."